`EVENT_SUBSCRIPTION`, `VIDEO_SUBSCRIPTION_REQ` and `STREAM_CLOSE_REQ` are the optional control-plane actions available during a Zoom RTMS media stream. The lifecycle document in the Zoom plugin for Claude, part of the anthropics/knowledge-work-plugins repository, places them after the steps for receiving media data and answering heartbeats, and before the `.rtms_stopped` event that ends the stream. All three are marked as optional.